**Installing Claude Code without sudo**

Running npm with `sudo`, or having a root-owned global npm directory, is the usual reason a Claude Code install is refused for lack of permission, so `sudo` should be avoided. To stay with npm, run `npm config set prefix ~/.npm-global` and put that location's `bin` directory on the PATH. To skip npm, use the native installer, `curl -fsSL https://claude.ai/install.sh | bash`. Either approach addresses the npm failure reported as `EACCES` / permission denied.